A daily volume of 55 billion Claude tokens was reported in Anthropic's customer case study for the platform run by Warp, maker of an agentic terminal. Claude models received 65% of the tokens from conversations with the company's own coding agent, Warp Agent. Those conversations numbered 40 million altogether when the study was written.